**Q: Our OpenTelemetry collector is configured through server-managed settings, but data stopped arriving from people using Claude Code on Pro and Max plans. Did something break?**

This matches a deliberate change. Claude Code 2.1.359 (January 5, 2027) changed most sessions on a Free, Pro or Max plan to no longer export OpenTelemetry data to a collector that only server-managed settings name.

Two conditions define it. The session is on a Free, Pro or Max plan, and the collector is named in server-managed settings and nowhere else. The change covered most such sessions rather than all of them, so a few sessions may still export while the rest don't.